**A system message is refused because of the model**

Not every model can accept system-level context in the middle of a conversation. If you send a `system.message` event to a Claude Managed Agents (beta) session and the agent's primary model lacks support for mid-conversation system injection, the event fails validation and the API rejects it. Code that handles this case should look for the validation error named `model_does_not_support_mid_conversation_system`.